Converting a Claude conversation into an eval transcript means flattening it into a JSON list of turns, each with `role` and `content`. Messages keep the roles `system`, `user` and `assistant`. A tool invocation becomes a `tool_call` entry with the tool's `name` and pretty-printed arguments as `content`, and its output becomes a `tool_result` entry. Extended thinking goes in the optional `thinking` field of the assistant or `tool_call` turn it came before, and `attachments` is optional too. The `/claude-api build-eval` layout saves the list as `traces/<id>_rep<k>.json`.